**Which failures should make a Claude Managed Agents stream client reconnect, and which should make it give up?**

That depends on when the failure happens. Anthropic's TypeScript reference custom tool loop reconnects after any error raised while iterating a stream that's already open, since some runtimes throw their own error on a stream timeout. Errors while connecting face a stricter test:

```typescript
} catch (error) {
  if (!(error instanceof Anthropic.APIError)) throw error;
  const status = error.status ?? 500;
  if (status < 500 && ![408, 409, 429].includes(status)) throw error;
} finally {
  stream?.controller.abort();
}
await sleep(1000);
```

Only an `Anthropic.APIError` with status 408, 409, 429, 5xx or no status is retried; a 404, for instance, is thrown. Before either kind of retry, the old stream (from `client.beta.sessions.events.stream`) is closed and the loop pauses 1000 ms.